A team is building an agent that migrates an old billing codebase, handing pieces to subagents and calling many tools. It uses Claude Opus 4.7 turned up high, but the output limit was copied from a small chat demo, and the work gets cut short.

On Claude Opus 4.7, the two top effort levels, `xhigh` and `max`, call for a large `max_tokens`. Effort (`output_config.effort` in the Messages API) sets how many tokens Claude spends, and `max_tokens` caps the output. A generous cap gives the model room to think and act across subagents and tool calls. A reasonable default is to begin at 64k tokens and tune from there.

With the Python SDK, the relevant request arguments are:

```python
max_tokens=64000,
output_config={"effort": "xhigh"},
```

The team can then adjust the number after watching real migration runs.